Keep the sign-in and the program in the same environment when developing against the Claude API on Windows. A script can find a sign-in that was made with the `ant` command-line tool in the Linux environment only if the script is also run there. To get the tool into that environment in the first place, use the curl installer:

```bash
curl -fsSL https://platform.claude.com/install/ant.sh | sh
```

The environment in question is Windows Subsystem for Linux (WSL).